**When `02_protocol_metadata.json` says the protocol status is "complete", does that mean the clinical-trial-protocol skill considers it final?**

No. "Complete" refers to assembly; the same file labels the protocol a draft. On finishing Step 5, the clinical-trial-protocol skill in Anthropic's anthropics/healthcare repository updates `waypoints/02_protocol_metadata.json` with values that include:

```json
{
  "protocol_version": "1.0 Draft",
  "regulatory_pathway": "[IDE or IND]",
  "protocol_status": "complete",
  "final_protocol_file": "protocol_complete.md",
  "step_2_status": "completed",
  "step_3_status": "completed",
  "step_4_status": "completed",
  "step_5_status": "completed",
  "sections_completed": [1, 2, 3, 4, 5, 6, 7, 8, 9, 10, 11, 12],
  "sections_pending": []
}
```

The pathway is IDE for a medical device or IND for a drug. The file's notes read "DRAFT for planning purposes" and state that the protocol requires biostatistician review, clinical expert review, IRB approval and FDA feedback.